Freelance illustrator Mei pays for Claude Pro and has made a project timeline she wants one client to see. In the Share menu of her Claude artifact she looks for a setting like "only these people" and finds just two choices.

That matches the plan. On Claude Pro, Max, and Ultra plans, "Who has access" offers "Only you" or "Anyone with the link." The first adds no general access, and the second opens the artifact to whoever holds the link.

To give one particular person access, Mei invites them by email, a beta feature. She clicks "Share," types the client's address in the "Invite people by email" field, selects the Invite option that shows the address, picks an access level, and clicks "Invite." The client then signs in to Claude with that address to open the timeline.